**CMEK, ZDR, HIPAA-ready and K-12 organizations: artifact app defaults**

Customer-managed encryption keys (CMEK) and organization-wide zero data retention (ZDR) change the defaults for Claude artifact apps (beta): organizations with either one start with Install as app, App permissions, and Full access to the computer all off. Some K-12 organizations start the same way. Organizations with HIPAA-ready configurations or a hybrid deployment can't turn the three settings on. Zero data retention, whether organization-wide or for Claude Code, doesn't cover these apps.